A game developer keeps two kinds of data for her multiplayer quiz: player profiles in one Google Firebase database and current scores in another. While testing, she needs to look up a profile, remove a dummy entry, search the remaining records and change a score. She wonders whether one tool can reach both databases.

The Firebase plugin for Claude Code reaches both. For Firestore, the database that holds her profiles as documents, the plugin's marketplace listing names three document operations: get, delete and query. For Firebase Realtime Database, where her scores live, it names read and write operations. So she would get the profile, delete the dummy document and query the rest in Firestore, then read and write the score in Realtime Database. The Firebase tools become available in Claude Code automatically once the plugin is installed, and she requests each operation in plain language.